`ghe_configuration_deleted` is the activity type that Anthropic's Compliance API uses when an admin deleted a GitHub Enterprise (GHE) configuration. It comes back from `GET /v1/compliance/activities` as a `GheConfigurationDeleted` object. The optional `display_name` preserves the name that the configuration had at the time of deletion. The object can also carry a `hostname` string and a `port` number, both of which may be absent or null.